Sessions created since the backup lose their `/workspace` files when a self-hosted Claude Managed Agents database is restored, unless you copy the files. A restore also affects turns that hadn't finished. Those turns run again, which means that their tool calls can repeat. Both effects come from replacing the deployment's database with the backup.